Hana leads a web agency's engineering team, which uses Claude Code through Claude Console. Her developers want to work with it from a browser, from a phone while travelling and inside the team's Slack, and one asks for help reviewing code. Her purchasing colleague adds that he would rather buy through AWS, as he does for other software.

Claude Enterprise answers both requests. It adds product surfaces that aren't available on Console: Claude Code on the web, Claude Code on mobile, Claude Code in Slack (called Claude Tag), and Code Review. The plan also brings custom data retention controls. Because Claude Enterprise is available via AWS Marketplace, procurement can run through the channel that the agency already has. To gain these surfaces, Hana's team provisions Enterprise accounts and developers switch their login from Console to Claude Enterprise.